**So the Claude underwriting co-pilot at Pacific Community Ventures wasn't live yet, and people still make the lending calls?**

Right on both counts, as of the Claude case study. The underwriting co-pilot at Pacific Community Ventures (PCV), in which Claude will extract and tag qualitative information from loan applications, was described as early work. PCV had set aside two months for testing and was targeting a rollout for late September, on the condition that all went well. As for who decides, Chief Data Officer Sachi Shenoy said the co-pilot augments the underwriters' decisions in a way that "never replaces the human."